A team using Claude Opus 5.6 or Claude Sonnet 5.6 with JSON output schemas can be throttled for a reason other than request or token counts. Those schemas have to be compiled, and an organization has only a share of compilation time. When that share is used up, Amazon Bedrock and Vertex AI respond with a 529, whereas the Claude API responds with a 429 whose error code is `schema_compilation_rate_limit_exceeded`.